Claude Fable 5.2 and Claude Mythos 5.2 have a single route on Amazon Bedrock, the `bedrock-runtime` endpoint. Because of that, Bedrock's platform-wide feature list does not settle what the two models support. The documentation page for `bedrock-runtime` lists the features that the endpoint lacks, and that list is the one to consult. Automatic caching is the exception and follows Anthropic's platform availability table, which says top-level `cache_control` returns a 400 on `bedrock-runtime` and explicit breakpoints should be used there.